`mode="protein"` is the argument that the totalVI reference in the scvi-tools skill of Anthropic's Bio-Research plugin adds for protein differential expression on CITE-seq data, which measures RNA and surface proteins. The rest of the call matches the RNA version: the trained totalVI `model` compares Leiden cluster `"0"` with cluster `"1"` through `differential_expression`. The reference then prints the first 20 rows of the result.

```python
de_protein = model.differential_expression(
    groupby="leiden",
    group1="0",
    group2="1",
    mode="protein"
)

print(de_protein.head(20))
```